Users of a travel-planning app can tap "discard this trip" on an itinerary they have abandoned. The PHP backend only hides the row in its own database, and the developer would like the matching agent conversation on Claude Platform to be removed too.

In Claude Managed Agents that conversation is a session, created from an existing agent and an environment. The Claude PHP SDK deletes one with a single call under the `beta` namespace, taking the session ID as its argument:

```php
$client->beta->sessions->delete($session->id);
```

To use it from the discard handler, the app stores each session's ID (shaped like `sesn_abc123`) next to the trip when it calls `$client->beta->sessions->create`. Note that `$client->beta->sessions->resources->delete` is a different call, which detaches one resource from a session.